**Q: Our Linux build needs the same version of Anthropic's `ant` CLI every time. Can the install script pin one, and how do upgrades work otherwise?**

The install script works on Linux, WSL and macOS and needs no sudo. In its plain form it installs the latest release, and running the same command again upgrades an existing install:

```sh
curl -fsSL https://platform.claude.com/install/ant.sh | sh
```

For a reproducible build, end the command with `sh -s X.Y.Z`, replacing `X.Y.Z` with the version number you want:

```sh
curl -fsSL https://platform.claude.com/install/ant.sh | sh -s X.Y.Z
```

Use the pinned form in your build, since the plain form fetches whichever release is latest at the time it runs.